Two situations make the Slack bridge for Claude Managed Agents in Anthropic's claude-quickstarts drop a reply at the signature check. One is a rotation of `SLACK_SIGNING_SECRET`: sessions in progress lose valid signatures, and a log line records the dropped replies. The other is age. Each signed route carries an issued-at time and is rejected after 24 hours, which stops a repeatedly failing delivery from staying live indefinitely but also costs longer agent runs their reply. For such runs, raise `MAX_AGE_SECONDS` in `src/route-signature.ts`.